Priya maintains an inventory system at a furniture wholesaler. She has begun hand-writing the message handling so that AI applications can look up stock levels, and a colleague on another project is hand-writing the opposite side, an application that connects to such services. Both are rebuilding something that already exists.

The Model Context Protocol (MCP) provides official SDKs for both jobs. Priya's piece is an MCP server, the program that exposes tools, resources, and prompts. Her colleague's piece is an MCP client, an application that connects to MCP servers. The official SDKs build either one, in TypeScript, Python, C#, Go, Rust, Ruby, Swift, Java, PHP or Kotlin. Each of them should pick the SDK for the language of their project and open that SDK's page, which has installation instructions, documentation, and examples.